Two nearly identical functions sit in a data analyst's notebook. One calls Claude on Amazon Bedrock with role instructions, and the other calls it without them. Every time Joaquín changes one, he forgets the other.

A single Python function with an optional system prompt replaces both. A system prompt is the text that gives Claude a role, sent through the `system` parameter of the Bedrock `converse` call:

```python
def chat(messages, system=None):
    params = {"modelId": model_id, "messages": messages}

    if system:
        params["system"] = [{"text": system}]

    response = client.converse(**params)

    return response["output"]["message"]["content"][0]["text"]
```

Calling `chat(messages)` sends no system prompt, and Claude responds as its default self. Calling `chat(messages, system=system_prompt)` makes Claude adopt the given role. The `if system:` check also skips empty strings, which a system prompt can't be. The last line returns the reply text.